**`skills/list` works across URI schemes**

`skills/list`, the enumeration method of SEP-2640, the Model Context Protocol (MCP) Skills Extension proposal created on 2026-04-23 (Final, historical record), serves entries for a server's skills whatever URI scheme they use. A skill is a directory of agent instructions containing a `SKILL.md`, conventionally addressed under `skill://`. The method is not confined to that scheme, and enumeration is uniform across schemes: an entry for `skill://git-workflow/SKILL.md` and an entry under a different scheme are listed the same way.